A site reliability engineer named Tomasz lets a Claude Agent SDK agent tidy up build servers with the `Bash` tool. He worries that a destructive delete command could run against the wrong folder, and so far his only safeguard is a warning sentence in the prompt.

He needs a check that runs in his own code ahead of each tool call, and the `PreToolUse` hook provides it. Hooks are callbacks that the Agent SDK fires at set points in the agent loop, and `PreToolUse` fires before a tool executes. Its common uses are validating a tool's inputs and blocking dangerous commands. Tomasz's callback can inspect the requested call and reject it. A rejected call does not execute, and Claude receives the rejection message instead. `PreToolUse` is available in both the Python and TypeScript SDKs.